The director of a contact center has three problems at once. Some conversations could be resolved with no staff member involved, her human agents need help in the middle of difficult ones, and leadership keeps asking what the business should fix.

Cresta's customer experience (CX) platform, as Anthropic described it on October 5, 2026, addresses all three. It powers AI agents that handle conversations on their own. It provides real-time guidance for the human agents working alongside those AI agents. It also surfaces conversation intelligence, which shows the business where to improve. Cresta sees customer interactions at volume through this platform, and it connected that conversation intelligence and its CX expertise to the Claude Agent SDK in Conductor, its agent for building other agents.